An esports tournament platform is budgeting time to run its match-stats agent's commands inside its own data center, near a game server with no public route. The lead wants an exact list of pieces that don't exist yet.

For Claude Managed Agents (beta), this is a move to a self-hosted sandbox, and the list has three entries. The first is a `self_hosted` environment, whose ID goes into new sessions and deployments. The second is an environment key, which the team generates in the Claude Console and the worker authenticates with. The third is the worker, a program that the team runs to carry out the agent's bash and file tool calls and return each result. The self-hosted sandboxes quickstart covers all three. On Claude Platform on AWS and Claude Models on Google Cloud (Anthropic managed), the key drops off the list, since the worker uses the platform's credentials.